Suppose a changelog writer for a software team finds that a tool call came through with `contents` missing. Its current code silently skips such calls, leaving that call with no answer in the conversation with Claude Opus 5.6.

In a manual streaming tool loop on the Claude API, a parsed input that fails validation is not run, but it does get a reply. The `tool_use` block completed and has an id, so the Python loop answers it with a `tool_result` flagged as an error:

```python
args = block.input
if not (isinstance(args, dict) and isinstance(args.get("path"), str)
        and isinstance(args.get("contents"), str)):
    tool_results.append({
        "type": "tool_result",
        "tool_use_id": block.id,
        "is_error": True,
        "content": json.dumps({"INVALID_JSON": json.dumps(args)}),
    })
    continue
```

The content wraps the rejected arguments under the key `INVALID_JSON`. This matters with `"eager_input_streaming": True`, where the server no longer validates inputs. The entry goes back in the user message with the other results.